Customer-managed encryption for Claude puts the encryption keys for the retention store, where Anthropic holds retained data, in the customer's own key management system (KMS). It is available to qualifying customers. Its scope has a limit: it controls key custody, not Anthropic's narrow safety review, in which designated personnel examine content that automated systems flagged for potential serious harm.